Owen, an IT lead, has just saved several changes under **Settings > Config** in Claude for Government. He is hunting for a deploy button and has started drafting a rollout job for staff laptops.

He doesn't need one, because there is nothing for an administrator to push. Timing depends on what a setting governs. Settings that govern the admin portal apply immediately. Settings that govern the Claude applications themselves are delivered to each member's application the next time that application refreshes its configuration.

Delivery is not always the last step. Most application changes take effect when the member restarts the application, and Claude Desktop prompts for that restart. If a colleague tells Owen that nothing looks different yet, the application may not have refreshed its configuration, or it may still be waiting for a restart.